**Effort on Claude Opus 5: a cost control, not a length control**

The effort parameter determines how much Claude Opus 5 thinks. Setting it to `low` or `medium` is the primary way to reduce token cost and response time, and these levels can be used liberally wherever quality holds. The parameter does not govern how much the model says. A lower setting can shrink the volume of thinking while failing to reliably shorten the response the user sees. Response length is a separate matter, controlled by an explicit instruction in the prompt.